**`capabilities` on `SDKSystemMessage`**

`capabilities` is an optional string array on `SDKSystemMessage`, the system initialization message of the TypeScript Agent SDK. It names the protocol behaviors that the Claude Code CLI implements, which lets an application feature-detect instead of comparing `claude_code_version` strings. The set is open, so ignore any value you don't recognize and test for the specific capability whose behavior you rely on. The field requires Claude Code v2.1.205 or later; earlier CLIs don't send it.

```typescript
capabilities?: string[];
```